While a person deliberates over one approval, an inline Rust loop for Claude Managed Agents (beta) reads nothing else from the session's stream. The same stall occurs when a custom tool takes a long time, because everything in the `match` runs before the loop asks for another event:

```rust
while let Some(event) = stream.try_next().await? {
    match event {
        // tools and approvals here are answered one at a time
        _ => {}
    }
}
```

To keep events flowing, move the slow tools and approvals into `tokio::spawn`, or into `spawn_blocking` if they block.